How many results can an async tool call take in the Claude Messages API? It can take more than one, but none after its final result. When a call has gone from a running result (`status: "running"`) to a final result, any further `tool_result` for it makes the request invalid. The remedy is to delete that extra block from `messages`. The 400 error for this case contains the words `was sent after the call ended`.